Auto repair shops use a tool that turns mechanics' notes into plain explanations for car owners, with each shop paying for its Claude usage. After a refactor of the settings that say who pays, every call is rejected with a 400. The developer's first idea is to have the shops reconnect.

The problem is in the request body. These settings are `billing_policy`, the parameter used by linked billing, a Claude Platform OAuth beta that charges Claude API requests to a customer's Claude organization. When `billing_policy` has a missing or invalid field, the response is `400 invalid_request_error` with no error code, and the fix is to correct `billing_policy`. To bill the shop, `bill_to` is `"user_profile"`.

Other causes return the same error, including a missing `user-profiles-billing-2026-10-01` beta header or a malformed `anthropic-user-profile-id`. Parameters can change during the beta.